To set an output cap, the developer of a city walking-tour generator measured a typical finished script and added a little margin. At `xhigh` effort on Claude Fable 5.1, some tours now stop before the last landmark, even though the visible text is shorter than the cap.

The cap is `max_tokens`, and it is one limit for everything produced in the reply. Reasoning or drafting done before the answer counts toward it, along with the answer itself. If the limit is reached before the reply is finished, the user receives a cut-off response.

This matters most at `xhigh` and `max` effort, where Claude Fable 5.1 can think for longer and might draft much of a long deliverable in its thinking. Set `max_tokens` with room for thinking plus reply, not only for the expected script length. Running such requests at `high`, the recommended starting point, is the simpler alternative.